A project coordinator who files the recap after every client call wonders whether the automated summaries in Zoom got measurably better once a new model was brought in, and who did the measuring.

Anthropic's case study on Zoom gives a number. After Zoom added Claude to its federated approach, its practice of using several third-party models together, Zoom AI Companion achieved a 14% accuracy improvement in meeting summaries. AI Companion is Zoom's AI assistant. The figure is based on Zoom's internal testing, so the coordinator should cite it as Zoom's own result. The case study describes the gain as enhancing the quality of post-meeting documentation, which is the work she does after each call.